**Cross-checking a claim against a large pile of reports**

A research agent that must compare figures across many reports has a job made of many pieces. In Claude Managed Agents (beta), outside Amazon Bedrock, the feature for it is dynamic workflows, which are also advised for any agent that uses other agents unless the user has ruled them out or wants low cost. All agents in a workflow run consume tokens, so cap the session. In the Python SDK:

```python
session = client.beta.sessions.create(
    agent=orchestrator.id, environment_id=env.id, async_tools={"type": "enabled"},
    budget={"type": "limit", "max_list_cost": {"amount": "2500", "currency": "USD"}},
)
```

The amount is in cents, so `"2500"` means $25.